**Worked example: counting files before committing a ticket-routing eval**

A developer has used `/claude-api build-eval` to build an eval for a Claude app that routes support tickets. The flow is named `ticket-router`, so its output sits in `.claude/hillclimb/ticket-router/`. The runner (the script that feeds each input to the app), the grader and the input examples live in a separate `evals/` folder. The open question is whether the transcripts in `traces/` should be committed.

The choice rests on real counts. The flow directory is measured twice, once with `traces/` and once without, and the runner and input files are added to both totals because they can live outside that directory. In this example the totals come out as follows:

| Option | Files | Size |
|---|---|---|
| Eval without `traces/` | 14 | ~2 MB |
| Eval with `traces/` | 254 | ~48 MB |

The larger option is justified only if the transcripts themselves are evidence the team wants in the repo. They are not, so the developer picks the recommended commit: runner, inputs, grader and the flow directory minus `traces/`.

Four patterns go into `.gitignore` to keep derived and bulk output out of the repository:

```
**/traces/
report.html
state.json
trajectory/
```

The files are then staged and committed. The message names both the flow and the baseline score, which is the score the app earned on the full input set before any change:

```bash
git add .gitignore evals/ .claude/hillclimb/ticket-router/
git commit -m "Add ticket-router eval, baseline score 0.81"
```